Claude for PowerPoint can replace an existing chart when the user explains what is wrong with it and what the audience should see. One user said a bar chart was trying to show two things at once, market share and growth rate, and asked for a visualization that makes both dimensions clear. Claude replaced it with a clustered horizontal bar chart whose bars were scaled proportionally. The new chart was native to PowerPoint and editable.